Being an Owner or Primary Owner on Claude Enterprise, or an Organization Admin on Claude Platform, satisfies the role requirement for connecting an Azure Key Vault key to Claude. The role alone is not enough. Before starting, confirm that your Anthropic organization has customer-managed encryption keys (CMEK) enabled, has the Compliance API switched on, and has been approved by Anthropic for Access Transparency.